An assistant that begins every new conversation from scratch has no record of earlier decisions, the user's preferences, durable facts or project context. A Claude marketplace plugin says it addresses this by letting the assistant capture those things and recall them across every tool the user works in, after a single connection. The plugin making that claim in its listing is Vertiso Memory.